**Plan review: a draft latency search for a Claude workload with subagents**

These comments address a draft plan for a measured latency search, which weighs Claude API configurations (model, effort and thinking together) on an eval.

**"Pick the model first, then tune effort."** Please sweep them jointly with thinking. Choosing in sequence can miss the winner, because a bigger model at low effort can outdo a smaller one at high effort on speed and quality at once, and the reverse also occurs.

**"Test only models smaller than ours."** The grid should hold each current-generation Claude model the account can call, larger ones included, at every effort level and thinking setting (on, off, up-front thinking off) that the model accepts. An older model belongs only if we run it today or it was requested. Other levers stay as they are in the current setup.

**"Subagents keep their present settings; check only the main model against the cost limit."** Subagent model and effort form their own axis and get the same search. The per-task limit is judged on the entire configuration, subagents and all.

**"Skip the models with the highest list price so the quick pass fits."** Postpone by measured cost and seconds per task, not by list price. Each model must also remain represented at its defaults.

**"Use easy tasks for the quick pass."** The subset has to be stratified, keep the hardest tasks, and be large enough for the percentile we chose.